Logging a turn as free of divergence would be a mistake when the comparison simply had not completed. On the Claude API, a response that starts very quickly can be serialized while cache diagnostics is still comparing it with the earlier request. Nothing can be concluded from such a turn, and the following turn is the place to look. The sign is a `diagnostics` field that is present, not `null`, and equal to `{"cache_miss_reason": null}`.